**Can Claude actually do anything in Microsoft 365, or does the connector only look stuff up?**

It can do both. Claude's Microsoft 365 connector, the link between Claude and an organization's Microsoft 365 services, can write as well as read and search. The actions come from a set of capabilities called write tools. With write tools turned on, Claude can act in Microsoft 365, for example by sending email, managing calendar events or updating a file in OneDrive or SharePoint. The feature is for Team and Enterprise accounts, and members can use it only after two approvals: a Microsoft Entra administrator's consent to the updated permissions, and an admin turning the tools on for the organization.